Dispatch planners at a regional water utility use Claude so steadily that they rarely go idle long enough to be signed out. Their tenant administrator, Tom, would like everyone to sign in afresh at least once a week regardless of activity. In Claude for Government, **Maximum session length** does this. It is the longest a member can stay signed in, even while active, before having to sign in again, and it applies to all products. By default there is no maximum.

Tom opens **Sessions and access** on the **Config** page and sets 10,080 minutes, inside the allowed range of 60 to 525,600 minutes (365 days). Each level can set or shorten the maximum but cannot lengthen it past what the level above allows, so an organization under his tenant could choose three days but not a month.